`claude plugin validate`, run in your shell, finds Claude Code plugin agent files whose frontmatter doesn't parse. These files are easy to miss because such an agent can still load. When it does, Claude Code ignores every frontmatter field, names the agent after its file, and gives it a generic description. In a plugin named `my-plugin`, that description reads `Agent from my-plugin plugin`. Run the check from the plugin directory:

```bash
claude plugin validate .
```